# Citation tags compared in the subpoena-triage skill

The subpoena-triage skill in the `litigation-legal` plugin of Anthropic's claude-for-legal repository instructs Claude to label every rule reference, case, statute and regulation in its triage output with its origin.

| Tag | Origin of the citation | Marked `verify`? |
|---|---|---|
| `[Westlaw]`, `[CourtListener]`, `[Trellis]`, `[Descrybe]` or the MCP tool name | Retrieved from a legal research connector | No |
| `[user provided]` | Supplied by the user, for example from the subpoena or prior matter work | No |
| `[web search — verify]` | Found by web search | Yes |
| `[model knowledge — verify]` | Recalled from training data | Yes |

The skill says that citations in the last two rows carry higher fabrication risk and should be checked first. It also says never to strip or collapse the tags, because they are counsel's fastest signal about which citations to verify before asserting them in objections or filings.

A rule named "No silent supplement" restricts when lower-confidence material may be used to cover a gap. If the configured research tool (Westlaw, CourtListener, Trellis, Descrybe or a firm platform) returns few or no results for the forum's rule, variant or pinpoint, Claude is to report what was found and stop. It may not turn to web search or model knowledge without asking. In the skill's words, "A lawyer decides whether to accept lower-confidence sources; the skill does not decide for them."

No tag removes the need to confirm a rule. The skill calls every rule it outputs a starting-point heuristic, to be checked for currency and local variant before it is asserted in writing. Its reason is that federal (FRCP 45) and state rules, state-to-state variants, local rules, standing orders and subpoena type all change objection deadlines, place-of-compliance limits, privilege-log requirements and cost-shifting.